**Keeping users informed during MCP operations**

A long-running job in a Claude Code plugin command should begin with a warning and end with a summary, with updates along the way:

```markdown
Steps:
1. Warn user: "This may take a minute..."
2. Break into smaller steps with updates
3. Show incremental progress
4. Final summary when complete
```

Feedback also belongs around ordinary MCP (Model Context Protocol) calls, where the command says what it is about to do and reports progress once the tool has answered. Both pieces of advice come from the "User Experience" guidance in the tool-usage guide of the mcp-integration skill, within Anthropic's plugin-dev toolkit.